The backend of an investor dashboard runs on TypeScript. Its team wants an agent that can work on Excel files and also follow the valuation checklist the company has written, without repeating that checklist in each conversation.

Skills in Claude Managed Agents fit both needs. A skill is a reusable, filesystem-based resource that gives an agent domain expertise and loads on demand. With the TypeScript SDK, the team passes a `skills` array of objects when creating the agent and awaits the call:

```ts
const agent = await client.beta.agents.create(
  {
    name: "Financial Agent",
    model: "claude-opus-5-6",
    system: "You are a financial analysis agent.",
    skills: [
      { type: "anthropic", skill_id: "xlsx" },
      { type: "custom", skill_id: "skill_abc123", version: "latest" },
    ],
  }
);
```

The first object names Anthropic's pre-built Excel skill. The second points to a custom skill, the checklist, by the ID it has in the Skills API. Agent creation uses the beta `managed-agents-2026-04-01`.